Yuki's first test of the new model proxy at her design agency failed, and she is unsure whether the address or the model is to blame. The proxy is an LLM gateway that will forward Claude Code's requests to a provider, and she sent the minimal check with her own URL and key:

```bash
curl -sS -w '\n%{http_code}\n' -X POST "https://llm-gateway.example.com/v1/messages" \
  -H "Authorization: Bearer <gateway-key>" \
  -H "anthropic-version: 2023-06-01" \
  -H "content-type: application/json" \
  -d '{"model": "claude-sonnet-4-6", "max_tokens": 1, "messages": [{"role": "user", "content": "."}]}'
```

The response tells her where to look. If the error names the model, she checks that the gateway routes that name and that the provider serves it. For any other `404`, she checks the URL path and, again, that the gateway routes the name.